No eligibility list, no marking, and responsibilities that sit with the customer: a platform serving Claude works under these terms after Anthropic tells it that its customers apply directly for Enterprise Frontier Safeguards (EFS). Every customer on that path reviews their own Safety Cases and is required to hold their own bucket and key. When such a platform offers zero data retention (ZDR), the eligibility check and mark are replaced by the procedure named "Let end customers apply for zero data retention."